For a community-theater box-office assistant, a volunteer developer needs two things from the `ant` CLI: a file of all agents that her YAML parser can load, and a bare list of agent names to paste into a message.

The first is `--format yaml`. The items of a list, or the events of a stream, come out as one YAML list that a parser can read:

```bash
ant beta:agents list --format yaml > agents.yaml
```

The second adds two flags. `--transform` selects part of each item with a GJSON path (a short expression that picks fields from JSON), and `--raw-output` changes how selected strings print. With `--format yaml --raw-output`, those strings appear as plain lines instead of a YAML list:

```bash
ant beta:agents list --transform name --format yaml --raw-output
```